**Declaring a license before a plugin is listed**

No plugin is listed in the Claude plugin directory without a license. An author can supply one as a file or as a manifest setting: a `LICENSE` file placed in the folder that contains `.claude-plugin/plugin.json`, or a `license` value in `plugin.json` itself. One of the two is enough. When neither is present, selecting **Validate** in the developer portal produces a blocking result titled **License missing**.